"Latency optimization on the Claude API" is the title of a Claude Cookbook notebook that a developer can run from start to finish. Its workflow has three parts. It builds a latency eval, meaning an evaluation of response time, for a sample agent. It applies latency techniques singly, one at a time. It also checks that the quality of the output stays above a threshold.